**Q: Is there a `sessions->sendMessage()` or similar in the Anthropic PHP SDK? I have a Claude Managed Agents session ID and a prompt string, and I can't find where the prompt goes.**

Prompts reach a Managed Agents session as events. In the PHP SDK you call `send()` on `$client->beta->sessions->events`, give it the session ID as the first argument, and pass a named `events` argument holding an array of event objects. Your prompt becomes a `user.message` event whose `content` is an array containing a text block:

```php
$client->beta->sessions->events->send(
    $session->id,
    events: [
        [
            'type' => 'user.message',
            'content' => [['type' => 'text', 'text' => 'Review the auth module']],
        ],
    ],
);
```

Even a single message sits inside the `events` array. If you plan to read the reply from the session's event stream, open that stream before making this call.